**Structured data from clinical notes, traced to the text**

Providers and researchers who want structured data out of clinical notes, with each item linked to its span in the original note, are served by one skill in Claude for Healthcare. The plugin's README calls this tracing "span-level provenance." The skill is `clinical-note-extract`, kept at `skills/clinical-note-extract` in Anthropic's plugin, which should not drive patient-care decisions without qualified human review.